**Q: What format are the message attributes in on Claude API and Anthropic SDK spans? I wrote a parser expecting raw Anthropic content blocks and it fails.**

The message attributes aren't in Anthropic's content block format. They are JSON strings that follow the message format of the OpenTelemetry semantic conventions for generative AI (the GenAI conventions), so parse the string as JSON and read it as GenAI messages made of parts.

The conversion is one to one: each Anthropic content block becomes one GenAI message part. A `text` block, for instance, turns into a `text` part. The same mapping applies to Messages API content and to Claude Managed Agents message events such as `agent.message`.